**Q: Can someone paste a curl command for sending our org's Claude API traces to an OTel gateway?**

This creates a telemetry destination, which is the Claude API's record of an OTLP/HTTP endpoint that receives your organization's exported spans:

```bash
curl https://api.anthropic.com/v1/organizations/telemetry_destinations \
    -H 'Content-Type: application/json' \
    -H 'anthropic-version: 2026-10-21' \
    -H "Authorization: Bearer $ANTHROPIC_API_KEY" \
    -d '{
          "endpoint_url": "https://gateway.example.com",
          "workspaces": {
            "type": "all"
          }
        }'
```

Set `ANTHROPIC_API_KEY` in your shell and replace `https://gateway.example.com` with your collector's base URL. That URL needs `https` and a hostname, any port you give must be 443, and it can't contain a query string, a fragment, or a username and password. A path prefix such as `/otlp` is allowed, but don't add `/v1/traces`. The `"all"` type covers every workspace of the organization.